**`left_mouse_up` and `mouse_move`**

`left_mouse_up` is an action in the browser toolset of the Claude Messages API that releases the left mouse button at a viewport coordinate. `mouse_move`, from the same toolset, moves the pointer to a viewport coordinate without clicking. A viewport coordinate is a point in the browser viewport measured in viewport pixels. The inputs for the two actions are typed `BrowserLeftMouseUpInput` and `BrowserMouseMoveInput`, and both blocks carry `toolset_name: "browser"`.